**Q: How do I decode values like `pv`, `pyv`, `goal` and `done` in the Code Modernization plugin's telemetry?**

The Code Modernization plugin for Claude Code encodes every telemetry key as an integer.

- `pv` is the plugin version as major\*10000 + minor\*100 + patch.
- `pyv` is the python version as major\*100 + minor, so 311 is 3.11.
- `goal` is 0 unknown, 1 understand, 2 uplift (newer version of the same technology), 3 transform (rewrite in another technology) or 4 reimagine (rebuild on a new architecture).
- `done` adds up a power-of-two value for each step that has left its file: preflight 1, assess 2, map 4, and so on up to spec 32768.

A `done` of 7 therefore means preflight, assess and map have left their files.